**Q: The commerce-agents shopping agent already enforces cart limits under a lock, so my backend can skip those checks, right?**

No, the backend has to enforce them as well. In anthropics/commerce-agents, `gated_add_to_cart` in `shopping_agent/gates.py` applies two caps under a session lock: `max_quantity_per_item` limits a line's quantity after the write, and `max_cart_lines` limits the cart. Both are set in `shopping_agent/config.py`. That lock is per process, however, so the `StorefrontBackend` cart methods enforce the same caps too. Eligibility, pricing and inventory also belong to the backend, in the shopping role and the merchant role alike.